**`claude install` and the npm deprecation notice**

`claude install` is the command that Claude Code 2.1.15 told npm users to run. That release added a deprecation notification for npm installations, which also pointed to https://code.claude.com/docs/en/setup for more options. Separately, version 2.1.15 improved UI rendering performance with React Compiler.

```bash
claude install
```